**Per-skill effort level in Claude Code: possible? What takes priority?**

Possible, with the `effort` field in the skill's `SKILL.md` frontmatter. The options are `low`, `medium`, `high`, `xhigh` and `max`, though which levels are available depends on the model.

```yaml
---
name: my-skill
effort: high
---
```

The value applies for the rest of the current turn. It overrides the session's effort level, but it does not override the `CLAUDE_CODE_EFFORT_LEVEL` environment variable, so check that variable if the field appears to do nothing. For a skill that also sets `context: fork` and therefore runs in a forked subagent, `effort` sets the subagent's effort level instead.